**Where's my usage shown in unified Claude?**

Open **Settings > Usage**, or go directly to claude.ai/settings/usage. That's where you check your usage in the unified Claude experience, the version of Claude in which chat and Claude Cowork share a single conversation. Everything you do with Claude counts toward your plan's usage limits, whether it's a quick question or a multi-step task. Expect longer tasks that search the web, run code, or create files to generally consume more. For ways to use less, read Anthropic's support article "Usage limit best practices" at support.claude.com/en/articles/9797557.